To add an MCP toolset in the middle of a Claude API conversation, supply it as the tool definition in a mid-conversation system message. This beta capability needs two headers: `inline-tools-2026-09-15` for inline tool definitions and `mcp-client-2026-09-15` for the MCP connector. To pin the tools that each server reported, return the response's record of that fetched list. The record is the `mcp_tool_listing` block.